Two graphic designers share a studio. One of them, Aiko, hands her partner a list of quality criteria that includes "feels like me" and "has the right energy". Her partner cannot use it on anything.

The Practice Articulation Workbook, an exercise in Claude Academy's "AI Fluency for Creative Work" course, sets a bar that Aiko's list misses. The exercise has you put your own practice into words across what you make, how you make it, and how you work. You then convert those descriptions into standards that a peer could apply to work that is not yours. For Aiko, this means rewriting each criterion until her partner could pick up a stranger's poster and judge it with the list alone. The workbook belongs to the course's lesson on Description and Discernment.